**Five mistaken beliefs about MCP tunnels on Claude Platform**

*"Anyone can turn a tunnel on."* MCP tunnels, which connect Anthropic's back end to MCP servers inside a private network without an inbound port, are a research preview. You have to request access first. Claude Enterprise has its own MCP tunnels documentation, and the corrections here concern Claude Platform.

*"Outbound-only means requests leave my network and never enter it."* The phrase applies to the connection alone. A connector in your network dials out to the tunnel edge, the Cloudflare servers that carry the tunnel, so the firewall records only egress on port 7844. After that connection is up, MCP requests flow the other way over it, from Anthropic toward your network.

*"The tunnel connector is a kind of Managed Agent."* The connector is cloudflared, Cloudflare's open-source software, and it has no relation to a Managed Agent. "Outbound connector" and "tunnel connector" are both names for it. Its work is to start the outbound connections and to move encrypted traffic between the edge and the proxy, Anthropic's routing container.

*"`mcp-proxy` and `mcp-gateway` are two services."* Both identify the proxy. The image, the Compose service and the Helm container use `mcp-proxy`. The name `mcp-gateway` shows up in the path `/etc/mcp-gateway/config.yaml` inside the container and in the Helm values prefix `gateway.config.*`.

*"The tunnel needs a listening port exposed on my side."* No inbound port is opened at any stage. The connection that cloudflared established stays open, and it carries requests inward and responses back out.